**Q: I never set `CLAUDE_CODE_DISABLE_FEEDBACK_SURVEY`, yet the "How is Claude doing?" surveys don't appear in Claude Code on my machine. What else could be hiding them?**

Three other environment variables disable Claude Code's session quality surveys when set: `DISABLE_TELEMETRY`, `DO_NOT_TRACK` and `CLAUDE_CODE_DISABLE_NONESSENTIAL_TRAFFIC`. Any one of them is enough. Check your shell, and also look under the `env` key of your settings files:

```bash
echo $DISABLE_TELEMETRY
echo $DO_NOT_TRACK
echo $CLAUDE_CODE_DISABLE_NONESSENTIAL_TRAFFIC
```

One exception exists. Even with one of those three set, `CLAUDE_CODE_ENABLE_FEEDBACK_SURVEY_FOR_OTEL` opts back in to the surveys.